A helpdesk developer inherits an add-on from a colleague who has left. The only notes on how it was set up for installation in the company's Anthropic organization are a few old chat messages. He wants the current state, read from a Go program.

The Anthropic Go SDK provides `client.Organization.Plugins.InstallationSettings.List`, which lists one plugin's installation settings. He passes a context, the plugin ID as a string, and an `anthropic.OrganizationPluginInstallationSettingListParams` query.

```go
settings, err := client.Organization.Plugins.InstallationSettings.List(
	ctx,
	pluginID,
	anthropic.OrganizationPluginInstallationSettingListParams{},
)
```

The request is GET /v1/organizations/plugins/{plugin_id}/installation_settings, and the result is a page of type `*pagination.PageCursor[anthropic.PluginInstallationSetting]`. `List` takes the plugin ID as its string argument, whereas `Update` and `Remove` on the same sub-resource take a target.